**Q: I'm moving my script that edits telemetry destinations over to Claude Platform on AWS. I assume I keep my `Authorization: Bearer` line with the Anthropic API key and just swap the host?**

Swapping the host isn't enough, because the authentication changes too. On Claude Platform on AWS, the request to the beta Update a Telemetry Destination operation (which edits an OpenTelemetry export endpoint) is signed with AWS Signature Version 4 (SigV4) using your AWS credentials. Remove the Bearer header and give curl these two options:

```bash
--aws-sigv4 "aws:amz:$AWS_REGION:aws-external-anthropic" \
--user "$AWS_ACCESS_KEY_ID:$AWS_SECRET_ACCESS_KEY"
```

The last part of the `--aws-sigv4` string is the service name, `aws-external-anthropic`, and the part before it is your region. The `--user` option carries the access key ID and secret access key, joined by a colon. Anthropic's AWS example also sends the `x-amz-security-token` and `anthropic-workspace-id` headers.